Over two years, the team at Priyanka's travel-booking site has piled up PostHog analyses, some useful and some stale. She is the product analyst, and she wants to review what exists, fix a few, remove duplicates, and keep one new analysis. She checks whether the PostHog connector for Claude has tools for that kind of cleanup.

The connector's Claude marketplace listing says that users can build and manage insights, and it lists six insight tools:

```
insight-create-from-query
insight-get
insights-get-all
insight-update
insight-delete
insight-query
```

Going by the names, `insights-get-all` and `insight-get` match her review, `insight-update` matches the fixes, and `insight-delete` matches the removals. `insight-create-from-query` fits the new analysis, and `insight-query` completes the set. One spelling detail matters if she documents them: `insights-get-all` uses the plural, while the other five begin with the singular `insight-`.